A price chart with trade markers, equity and drawdown, a trade ledger, Monte Carlo and a metrics board together make up the full backtest report that one Claude marketplace plugin shows. Users reach that report after running a strategy from Claude, and they can rerun the backtest as well. The markets covered are crypto, forex and equities, and the plugin providing all of this is TextToQuant.